**Finding who changed a federation issuer, and when**

To see who created, last updated or archived a federation issuer, look for a tagged ID beginning with `user_` or `svac_`. The Anthropic Terraform provider reports these IDs in `created_by_actor_id`, `updated_by_actor_id` and `archived_by_actor_id` respectively. The time of creation is in `created_at`, and the time of the latest update is in `updated_at`. All five attributes appear on each issuer listed by the `anthropic_federation_issuers` data source.